# Worked example: a login, a code, and a CAPTCHA in Claude's built-in browser

Marta asks Claude Desktop on Windows to list delivery times from a supplier's portal. The built-in browser opens beside her conversation.

**Login.** Claude shows a secure sign-in form. Marta checks the address on it and enters her details rather than declining, and the browser fills them in. The form is designed to keep her password out of the conversation, though Claude might read anything the portal displays back. Claude can now act as her on that site.

**One-time code.** The portal emails a code. Claude finds it in her connected email and offers **Fill in** or **Type it instead**. A code Claude finds is visible to it and stays in the chat, while the secure form is designed to keep a typed code out. She confirms the site named on the form, knows she requested this code, and types it. Some sites require typing the code yourself, some organizations lack sign-in codes, and on Team and Enterprise plans an owner decides whether Claude can find them.

**CAPTCHA.** Claude is designed to ask before attempting a human check. **Let Claude try** grants permission for one check on one site for up to three minutes. **Go to the page** lets Marta solve it, and **Dismiss** has Claude leave it alone. She picks **Go to the page**, completes it, and tells Claude she's done.

**Let Claude try** is missing on some sites and tasks, and needs an owner's approval first on Team and Enterprise plans. Following the portal's terms, including limits on automated access, is Marta's responsibility.